**Federation rules in the Claude API**

A federation rule is an authorization rule that binds an external OIDC (OpenID Connect) identity to Anthropic. The Claude API represents it as a `BetaFederationRule` object, and the Get Federation Rule endpoint returns that object, with `type` shown as `"federation_rule"` in the example response.

The rule works in two steps. It evaluates its match conditions, and it then mints an OAuth access token for the target that it resolves to. Each minted token is scoped to a single workspace, and that workspace is one where the rule is enabled. A rule can be enabled for several workspaces, but this does not produce a token that spans them. In that case the caller picks the workspace at exchange time.

Workspace membership adds one more condition, and whether it applies depends on how the rule was enabled. When a rule is enabled through `workspace_ids` or `applies_to_all_workspaces`, the target service account must be a member of the workspace that the token is scoped to. Membership in the default workspace is implicit, so the service account always satisfies the condition there. Rules that carry only the legacy `workspace_id` binding are the exception and do not enforce membership.

To inspect one rule, send `GET /v1/organizations/federation_rules/{federation_rule_id}` with the rule's ID in the path. This call has its own authentication requirement: it needs an OAuth access token with the `org:admin` scope, and Admin API keys are not accepted.